An accounts clerk at a tutoring company receives a document from Anthropic that shows money coming back and cites the number of a bill the company paid earlier. He had assumed that any refund would arrive as a corrected version of the old bill.

What he has is a credit note. For a Claude Team plan purchased directly on the web, Anthropic issues one when it refunds part of an invoice after that invoice has been issued. A typical case is the tax on an invoice, refunded after an organization is marked tax-exempt. The credit note references the original invoice, so the clerk can match the two and file them together.

The original stays as it was, because Anthropic can't edit or reissue an invoice once it exists. A credit note is also one source of the account credit that appears as "Applied balance" on later invoices.